**Q: skill-creator is installed in Claude Code. What do I run to kick off an evaluation, and do I need to hand-write a test file first?**

Just ask Claude in plain language and name the skill you want tested:

```text
evaluate my summarize-changes skill with skill-creator
```

You aren't left to prepare the tests alone, because the skill-creator plugin walks you through writing the test cases. For those cases it saves the prompts, the input files and the expected behavior in `evals/evals.json`, located inside the directory of the skill being evaluated. The plugin then runs the loop that compares results with the skill against results without it.